Access that goes further than the Skill itself is the reason one pattern in Agent Skill instructions draws High concern during enterprise vetting. A reviewer recognizes it as a server name and a tool name joined by a colon, written `ServerName:tool_name`, which refers to an MCP tool. The risk tier assessment names this indicator MCP server references.